How far can a better prompt lift a cheaper model setting? One measured migration of a Claude-powered app saw the mid tier's low-effort score move from 0.64 to 0.98 once the dated prompt was reworked with the model held fixed. A lighter mechanical audit ahead of the model-and-effort search has not been tested for the same effect; audited configurations scoring far above swap-only ones in an earlier program is only a hint. The step that earned the gain was the round-3 transcript-driven cleanup.